**After a rejected update, do I need rollback logic?**

*Q: One bad value in my Claude Tag request got it rejected. Should I now go back and revert the valid settings that were in the same call?*

There is nothing to revert. Settings updates in the Claude Tag API (beta, Claude Enterprise organizations only) are all-or-nothing. If the API rejects one setting in a request, it stores none of the settings in that request. This holds for Slack channels and Slack workspaces alike.

For example, if you send new instructions together with a value that the API refuses, the instructions aren't saved either. Fix the rejected setting, then resend everything that you wanted changed, including the valid settings, because none of them took effect the first time.